It is mid-afternoon at a fintech startup, and several developers have Claude Code sessions running on the company's own machines, with commits that haven't been pushed. Lena, the platform lead, has to bring those machines to a newer version before turning on a proxy for them.

Claude Code's self-hosted Agent Proxy (public beta) requires every runner in the self-hosted environment to be on v2.1.352 or later before the first Agent Proxy key is issued. Lena follows three steps in order:

1. Prepare the runners for the update.
2. Update Claude Code.
3. Replace each running runner, or stop it if it's an on-demand runner.

The third step affects her developers. Replacing or stopping a runner interrupts its sessions, which can lose unpushed work, so she asks the team to get their work pushed before she begins that step.